**Hi, I'm pretty new to all this. Before Zoom can start sending events to my app, what do I actually need to have in place?**

The Zoom plugin's `setup-zoom-webhooks` skill, in Anthropic's anthropics/knowledge-work-plugins repository, lists three prerequisites for receiving Zoom webhooks:

1. A Zoom app with Event Subscriptions enabled.
2. An HTTPS endpoint to receive the webhooks, meaning an address on your server where the events arrive.
3. A webhook secret token for verification, which your code uses to check the signature on each incoming request.

If authentication is the part giving you trouble, the skill does not cover OAuth setup itself and sends you to the `zoom-oauth` skill instead.